**How file and bash tools enable non-coding work**

Reading a CSV file, searching the web, building a visualization and interpreting metrics are kinds of digital work that Anthropic says Claude in Claude Code can do once it has tools for running bash commands and for editing, creating and searching files. Anthropic, writing on September 29, 2025, described the result as general-purpose agents with a computer. Letting agents work on a computer as humans do is the key design principle behind the Claude Agent SDK.